"Always on" is the API support status of Claude's PDF support, and it appears for two APIs: the Messages API and Managed Agents. The label means a developer has nothing to enable before sending a PDF. The feature is also available on every Claude model, `claude-opus-5-6` and `claude-haiku-5-5` among them. Individual platforms can still limit how the file is supplied; Amazon Bedrock, for example, takes base64 sources only.